If a Claude Enterprise organization tries to delete an RBAC Group through the Claude API and receives HTTP status 403, the response body is worth checking at `error.details.error_code`. Of the three codes listed for the beta Delete RBAC Group endpoint, two go with status 400 and one goes with status 403. The one paired with 403 is `sandbox_egress_restricted`. The endpoint may also respond with the general HTTP errors common to every method.